Mei-Ling's script for removing Plugins from her manufacturing company's Claude Enterprise organization prints only "request failed" when something goes wrong. She wants messages that tell the on-call engineer what actually happened.

The Plugins API's Delete Plugin endpoint, `DELETE /v1/organizations/plugins/{plugin_id}`, reports its own error codes in the response body, as the value of `error.details.error_code`. There are two of them:

- `cmek_key_disabled`, with HTTP status 400
- `sandbox_egress_restricted`, with HTTP status 403

Reading that field is more precise than reading the status alone, because the endpoint also returns a 400 when asked to delete a Plugin synchronized from a repository. Mei-Ling's handler should print the HTTP status along with `error.details.error_code` when it is one of these two values. It also needs a fallback branch, since this endpoint, like any method, can return the Claude API's general HTTP errors.